The `workspace_id` config key records the target workspace of a profile, a saved Claude API login in `ant`, the Anthropic CLI. Changing the key does not rebind credentials that were issued earlier. A full retarget is therefore an edit followed by a fresh login under the same profile, which mints a token for the new workspace:

```sh
ant profile set workspace_id wrkspc_01... --profile <name>
ant auth login --profile <name>
```